# Briefing: Claude updates for documents, decks, and Office security review

Four updates from Anthropic's Claude changelog concern people who prepare contracts and presentations, and the administrators who oversee those tools.

**Contract markup in Claude for Word.** When Claude for Word edits a counterparty's markup, meaning the revisions made by the other party to a document, it now lists its edits as tracked changes in one place. The user can accept or reject each one individually.

**Deck building in Claude for PowerPoint.** Claude for PowerPoint now builds several slides at once. The stated benefit is speed: a full deck comes back sooner.

**Design and Slides in Claude Desktop on third-party (3P).** Design and Slides are for making designs and slide decks with Claude. They are now generally available in Claude Desktop on third-party (3P). This update is separate from the PowerPoint change, although both involve slide decks.

**Security review for Claude Enterprise admins.** Admins on Claude Enterprise can now use the security center to review the security controls for Claude in four applications: Excel, Word, PowerPoint, and Outlook. Two of those, Word and PowerPoint, are the applications that received the editing and slide-building updates above.

For a team that negotiates agreements, the Word change matters most, since every Claude edit to the other side's markup can be decided from one list. A team that produces presentations has two items to note, one in PowerPoint and one in Claude Desktop on 3P.